An online shop owner wants to see how order sizes are spread, with the average and the midpoint marked on the same picture.

The histogram pattern in the data-visualization skill, found in the Data Analyst plugin of Anthropic's knowledge-work-plugins repository, calls `ax.hist` with `bins=30`, white edges and `alpha=0.8`. It then draws two dashed vertical lines with `ax.axvline`, red for the mean and green for the median. Each line's label contains its value, so the legend shows both numbers.

```python
PALETTE_CATEGORICAL = ['#4C72B0', '#DD8452', '#55A868', '#C44E52', '#8172B3', '#937860']

fig, ax = plt.subplots(figsize=(10, 6))
ax.hist(df['value'], bins=30, color=PALETTE_CATEGORICAL[0], edgecolor='white', alpha=0.8)

mean_val = df['value'].mean()
median_val = df['value'].median()
ax.axvline(mean_val, color='red', linestyle='--', linewidth=1.5, label=f'Mean: {mean_val:,.1f}')
ax.axvline(median_val, color='green', linestyle='--', linewidth=1.5, label=f'Median: {median_val:,.1f}')
ax.legend()
```